After a merger, two delivery-routing teams share one repository and one argument: should the step that collects GitHub's signed proof of identity be a shell command or JavaScript? Each side suspects the other's version yields something different.

For Workload Identity Federation (WIF), which exchanges a GitHub Actions OIDC token for a short-lived Anthropic access token used on the Claude API, the two approaches are equivalent.

- **Shell step:** curl calls `$ACTIONS_ID_TOKEN_REQUEST_URL`, sending `$ACTIONS_ID_TOKEN_REQUEST_TOKEN` as a bearer credential and the audience as a query parameter.
- **JavaScript step:** `actions/github-script@v8` exposes the same capability through `core.getIDToken(audience)`.

In both example patterns, the audience is `https://api.anthropic.com` and the resulting JSON Web Token (JWT) is written to `/tmp/gha-jwt`. The `id-token: write` permission is needed either way. The routing teams can choose by preference, or keep one style per workflow, because later steps find the JWT at the same path.